# Questions and answers: multi-platform Bun builds with the TypeScript Agent SDK

**What does a working build look like for one platform?**
This program, compiled with `bun build --compile`, embeds the Claude Code binary for macOS on Apple Silicon:

```typescript
import binPath from "@anthropic-ai/claude-agent-sdk-darwin-arm64/claude" with { type: "file" };
import { extractFromBunfs } from "@anthropic-ai/claude-agent-sdk/extract";
import { query } from "@anthropic-ai/claude-agent-sdk";

const cliPath = extractFromBunfs(binPath);

for await (const message of query({
  prompt: "Hello",
  options: { pathToClaudeCodeExecutable: cliPath },
})) {
  console.log(message);
}
```

**Can one executable serve macOS, Linux and Windows?**
No. Each compiled executable embeds a single platform's binary, so the platform package named in the first import must match the `--target` of that build.

**How do I build for a platform other than my own machine's?**
Install the non-matching platform package yourself. For Linux on x64:

```bash
npm install @anthropic-ai/claude-agent-sdk-linux-x64 --force
```

**What changes for Windows?**
The subpath after the package name is `claude.exe`. For Windows on x64, the first line becomes:

```typescript
import binPath from "@anthropic-ai/claude-agent-sdk-win32-x64/claude.exe" with { type: "file" };
```

**Where does the binary go when the executable runs?**
The `extractFromBunfs()` function, exported by `@anthropic-ai/claude-agent-sdk/extract`, copies it from the executable's virtual filesystem to a per-user temp directory. Its return value is the real path, which the program passes as `pathToClaudeCodeExecutable`.

**Does development need different code?**
It does not. When the program is not a compiled executable, `extractFromBunfs()` hands back its input path unchanged.